Three calls come back from Claude's computer use toolset (`computer_toolset_20260801`) in one response, the application answers only one, and the follow-up request never goes through. This is the failure of an agent loop, the program relaying actions and results, that reads just the first `tool_use` block. The Messages API expects a `tool_result` for every block in such a batch of actions. When even one is missing, the request is rejected with `invalid_request_error`.